`NewBetaManagedAgentsAlwaysAllowPolicyParam()` is one of the constructors added in v2 of the Claude API Go SDK (API version `2026-10-21`). A struct gets such a constructor when its sole field was a required `Type` with a single possible value. Where the struct is a member of a union, assigning a pointer to the empty struct is also accepted.

```go
anthropic.NewBetaManagedAgentsAlwaysAllowPolicyParam()

// As a union member
OfAlwaysAllow: &anthropic.BetaManagedAgentsAlwaysAllowPolicyParam{}
```